/campaign-plan is a command that ships with the Marketing plugin for Claude. Running it generates a full campaign brief with six parts: objectives, audience, messaging, channel strategy, content calendar, and success metrics. Because the command is already structured around objective, audience, message, and metrics, it works as a starting point for building a campaign brief in Claude Cowork.